Three topics are singled out by name for anyone who has finished a first request to Claude and wants to build a real integration on the Messages API. Two of them are multi-turn conversations and system prompts. The quickstart programs in Java, PHP, Ruby and Rust, which send one user message with a limit of 1000 tokens and print the reply's text, show none of the three. The third topic, which Claude Platform counts among the core Messages API patterns used in every Claude integration, is stop reasons.